**Q: I'm new to contributing to anthropic-sdk-java. If my code hits an enum value it doesn't recognize, throwing an exception is the safe thing to do, isn't it?**

Not under this repository's review rules. The REVIEW.md file of the Anthropic SDK for Java lists, among the things reviewers report as Important, "code that fails on an enum member, union variant or field this version does not know." Throwing on an unrecognized enum value is code that fails on an unknown enum member, so a reviewer would report it. The rule names three kinds of unknown things: an enum member, a variant of a union type, and a field. Failing on any of them, when the current SDK version doesn't know it, gets flagged.